**One of my agents collects links and forwards them to a second agent. Some open, some don't. What's the rule?**

It depends on how each link reached the first agent. In a Claude Managed Agents (beta) multiagent session, `web_fetch` opens a URL from another agent only if that agent got it through an accepted source, such as user message text, a web search result's address, or a non-PDF page fetched earlier that shows the full URL. A link the first agent found in `bash` output or an MCP tool result does not qualify.

The result of a direct custom tool call is an accepted source unless it is marked `is_error: true`. That holds even if Claude wrote the text, for example when the tool repeats its input.